**Q: I've started converting everything into skills: repo notes, one-off instructions, the lot. More skills is better, right?**

No. Claude Academy's AI-native SDLC playbook gives a narrower rule of thumb for Claude Code teams: write a skill for institutional knowledge that has to be applied consistently, and don't write one for anything that belongs in CLAUDE.md or in a prompt. A security standard, an API design convention or a brand rule fits the skill format, which is a folder with a SKILL.md saying when it triggers and what to do. CLAUDE.md is the file that keeps the agent's working knowledge in the repo, so material of that kind should stay there, and whatever suits a prompt should stay in the prompt.